**Letting guideline updates flow through in Claude Cowork**

Brand guidelines get revised, and whoever owns the brand system wants those revisions to carry through to the work Claude does with them, including a reusable brand skill like /on-brand. That advice applies specifically to maintainers of the system. In Claude Cowork, the step for them is to take the folder containing the brand files, such as Brand / System-Source, and create a project from it.